Priya builds a small weather dashboard and has Claude work on it in a Claude Code cloud environment. The dashboard pulls data from an outside service that requires a key, and she wants Claude to make real calls to that service without ever being shown the key.

Anthropic's changelog announced a feature for this, called network secrets for Claude Code. A user can store an API key or token as a network secret on a Claude Code cloud environment. The secret is stored on the environment, so it applies to any session there. Priya saves her key once as a network secret on her environment, and from any session in it Claude can call the API and use the key without seeing it.